**Strange result: I added a system prompt to a long Claude conversation, counted tokens again, and the total went down. How can more text mean fewer tokens?**

Dropped thinking blocks are a likely cause. Adding a `system` prompt partway through a conversation changes the content before the earlier thinking blocks, so they fail the prefix check, which compares that content with what each block recorded. If your count request sets `thinking.block_binding.prefix_mismatch_behavior` to `"drop_block"`, with the beta header `anthropic-beta: thinking-binding-controls-2026-08-01`, those blocks are dropped.

Token counting on the Claude API leaves dropped blocks out of the number it returns. When the dropped thinking is longer than the text you added, the total falls. The count response won't name the blocks, because token counting returns no `input_transformations` array.